A data analyst is designing a database table for the cases Anthropic sends her company about flagged messages, and she has been guessing at the columns. The List Review Cases endpoint (`GET /v1/compliance/review/cases`) in the beta Claude API reference settles the layout. Each case object in the response's `data` array has eleven fields:

- `id`, the unique case ID (`rvc_...`)
- `type`, always `"compliance_review_case"`
- `created_at` and `updated_at`
- `organization_id` and `workspace_id`
- `policy_categories`, `status` and `transcripts`
- `enforcement_actions` and `enforcement_action`

The singular `enforcement_action` is deprecated in favor of `enforcement_actions`, which also lists warnings and bans, so she should build on the plural field. Her `workspace_id` column must allow nulls: the value is null when the messages have no workspace, and it can be null for the default workspace.